**Sensitive code exposed before login**

An attacker may be able to reach sensitive code before logging in, or with no action at all from the victim. Some of that code has to run early, and some does so only by accident. A ranked inventory that tells the two apart is what one stage of the attack surface analysis produces in the Claude Security plugin for Claude Code. That stage is the early reachability audit.